Production code and other important files call for a safeguard before Claude gets to change them. With the Claude API's text editor tool (`str_replace_based_edit_tool`), edits are applied to your own filesystem, so the application should duplicate each file first and only then permit the edit. Those duplicates belong in a directory that lies beyond the ones Claude is able to modify. Building this copy-first step into your application gives you a backup system for the tool.